**Why scheduled Claude agent runs continue after an engineer leaves**

An engineer sets up recurring agent runs, later leaves the team, and loses Google Cloud access. The runs keep happening, because no individual run looks again at whether its creator is still authorized. Someone has to pause, update or archive the deployment for them to stop. The feature involved is scheduled deployments (beta) in Claude Managed Agents, as offered through Claude Models on Google Cloud (Anthropic managed). In that offering Anthropic runs the Claude API, Google Cloud handles access and billing, and a deployment's access check happens at creation.